**What brings the agent's next response**

Script output, the end of a script, or an incoming message prompts a waiting agent to go on, and a call turning into an MCP Task can too. The message may be yours, a subagent's reply, the primary thread's follow-up, or a notice that a workflow run ended. The pause follows any response that uses no tool or does nothing but start scripts. It is skipped when a script-starting response is cut off or a script fails to start. This cycle belongs to async tools (beta) in Claude Managed Agents.